Some organizations can't send connectors to Anthropic for review from the Claude Console and have to go through Anthropic support. What puts an organization in this group is a data setting on the Console organization itself. Examples include zero data retention, HIPAA readiness and a customer-managed encryption key. The rule belongs to sign-up from your connector, which shows a **Continue with Claude** option when someone adds your connector in Claude. Signing in with Claude is a Beta Service, so this behavior can change during the beta.